**There's a weird `sha256:` string where I expected a long message body in a connector call. What is it, and where did the text go? This is a remote session transcript from the Compliance API.**

It's a file reference. In some Claude Enterprise organizations, Claude can send text to a connector through a file, and the `tool_use` block's `input` then holds `sha256:<hash>:<path>` in place of the long text argument.

Look for the text at the end of the matching `tool_result`. There is normally one `text` entry per reference, made of a header line followed by the content:

```
[Text from file sha256:<hash>:<path>]
```

Everything after that first line is the text. A call with two such references would end with two entries, and you can pair them with the input by the reference string.